Gareth, a DevOps engineer, once wired up a small script that prints the team's shared agent instructions whenever a coding session begins. After a recent update he notices that the same instructions seem to be in the context twice.

His script runs as a `SessionStart` hook in Claude Code and prints `AGENTS.md`. That was useful before Claude Code read the file on its own. From v2.1.277, Claude reads `AGENTS.md` directly, by default when no `CLAUDE.md`, `.claude/CLAUDE.md`, or `CLAUDE.local.md` is in the working directory or above it. Once that happens, the hook adds a second copy to the context, so Gareth should remove the hook.

For teammates whose sessions can't read `AGENTS.md` directly, such as those on versions before v2.1.277, a `CLAUDE.md` next to it with an import supplies the file:

```markdown
@AGENTS.md
```